An internal "saved answers" page at a furniture retailer stores only chat IDs and loads each claude.ai conversation when someone clicks. One link now opens nothing, though the chat still appears when the developer lists chats. Its author had tidied up her sidebar the day before.

The page relies on the chat endpoints of the Compliance API on Claude Platform, which serve Claude Enterprise data. When a user deletes a chat in claude.ai, the chat is still listed, with `deleted_at` populated, but its content is no longer returned. Presence in a listing does not mean that the messages can be read.

The developer should read `deleted_at` before offering a link and hide or label chats where it is populated. If saved answers must outlive a user's deletion, the page has to export chat content to its own archive at ingestion, because deleted content cannot be fetched afterward.